# Audit guide: scripts and hooks that Claude Code 2.1.341 can break

Custom glue around Claude Code, such as wrappers, hooks and text-matching scripts, depends on details that version 2.1.341 (December 9, 2026) changed. Search for each kind below.

**Scripts that match dialog text.** Key hints in dialogs moved to lower case, as in `enter to confirm`. *Action:* update every script that looks for the old text.

**Backslash-doubling hooks on Windows.** A `PreToolUse` hook that doubles the backslashes in a command became an obstacle, since Bash on Windows now refused most commands altered that way. *Action:* remove the hook. Version 2.1.340 made it unnecessary, and keeping it can lead `rm` to delete the wrong files.

**`git` wrappers on a self-hosted runner.** The set of git commands that start a session changed. *Action:* allow the new ones, which include `symbolic-ref`, `for-each-ref`, `version` and fetches into `refs/worktree/`. Those are examples, so start a test session to find anything else that the wrapper blocks.

**Launch wrappers on a self-hosted runner.** Sessions with very long tool lists began starting in a new way. *Action:* make the wrapper script pass on all three of these, and have it start Claude Code 2.1.341 or newer:

- `--session-args-file`
- `--sdk-url`
- `CLAUDE_CONFIG_DIR`

Test a launch wrapper with a session that has a very long tool list, because that is the case that the change affects.